**The chat message header in the Zoom Video SDK for Windows goes under `helpers/` like the chat helper does, doesn't it?**

It doesn't. The Windows API reference in the partner-built Zoom plugin (anthropics/knowledge-work-plugins) groups it with one other file under message interfaces, and both are included without the `helpers/` prefix:

```cpp
// Message interfaces
#include "zoom_video_sdk_chat_message_interface.h"
#include "zoom_video_sdk_session_info_interface.h"
```

The chat helper is a separate header that does use the folder: `helpers/zoom_video_sdk_chat_helper_interface.h`. So the two chat-related includes have different paths. `zoom_video_sdk_chat_message_interface.h` is written by filename alone, as is the session info header, `zoom_video_sdk_session_info_interface.h`.